A deputy IT director at a small state licensing board is bringing Claude for Government online for one group of staff. She has heard that someone must set per-person spending limits and choose which Claude apps people may use, and she expects to hunt through the admin portal for those settings. She doesn't need to. Her tenant, meaning the board's Claude for Government deployment, has one active organization, and in that case the tenant setup wizard includes the **Seat tiers** and **Products** steps. Seat tiers set each person's spend limits, and the optional **Products** step sets which Claude products members can sign in to. The condition is the number of active organizations: with more than one, each organization's owner completes those two steps in their own organization setup wizard.